A city's parking-permit office has a Claude-powered assistant that answers residents' questions, plus a fixed set of graded test questions. The developer is ready to start editing prompts but hasn't said what success looks like.

The `/claude-api hillclimb` workflow fits this job. It runs the eval, reads the failures, changes something in the app and runs again. Before any other planning question, it asks what the climb should optimize, and the options come from the metrics and perf fields that the eval actually records. There are four standard choices: raise the headline metric, cut cost per request, cut latency, or move to another model and recover the metric there. The question comes first because a higher score is only one possible purpose, and the loop behaves differently for each goal.